**Q: I'm building a receiver for MCP event webhooks, and I look up signing secrets by the `X-MCP-Subscription-Id` header. On a brand-new subscription the verification POST shows up with an id I've never seen. Is the server misbehaving?**

No, that is expected under the MCP Events extension (SEP-3415, created 2026-10-05, Final). On a first subscribe, the server sends the verification challenge while it is still processing `events/subscribe`, so your side has not been given the subscription `id` yet and cannot select a secret with it.

Check the signature against the secrets that are registered with your receiver and not yet associated with an `id`. Echo the nonce only if one of them verifies, since a receiver always verifies before acting. At that point you MAY record the header's `id` against the matching secret, without waiting for the subscribe response.